**I thought passing `settingSources: []` to `resolveSettings()` would turn off every source of configuration, admin policy included. Is that how the TypeScript Agent SDK treats it?**

It isn't. `options.settingSources` is a `SettingSource[]` that selects which filesystem sources get loaded, and the default is all of them. An empty array skips the user, project and local settings. Endpoint-managed policy is outside this option's control and loads independently of it.

```typescript
import { resolveSettings } from "@anthropic-ai/claude-agent-sdk";

const none = await resolveSettings({ settingSources: [] });
const projectOnly = await resolveSettings({ settingSources: ["project"] });
```

On a machine with endpoint-managed policy, both results can still contain policy values. `resolveSettings()` previews effective Claude Code settings without spawning the CLI. It is an alpha function, and its API may change before stabilization.